**Q: I set up the Documents plugin in Claude Code a while ago. Today it says `Anthropic retired the Documents server`. How do I reconnect it?**

Reconnecting isn't the fix here. The message says that Anthropic has retired the Documents server, and the remedy is to remove what still points at it. Claude Code users have two ways to do so: uninstall the Documents plugin, or remove the Documents MCP (Model Context Protocol) server. Since you installed it as a plugin, uninstalling the Documents plugin is the route that matches your setup. Someone who has Documents configured as an MCP server would remove that server.